**Finishing a Claude identity provider migration by turning provisioning back on**

User provisioning may still need to be switched back on when a Claude or Claude Console organization's new identity provider is in place, for example when the mode was set to "Invite only" earlier in the migration. If applicable, this is the seventh and last step. The administrator picks a provisioning mode and applies it by clicking "Save Changes". The options to select from are "Sync with SCIM" and "Approve automatically (JIT)".